**Q: Writing a runbook for our Claude Enterprise MCP tunnel: the first Docker Compose host just renewed its certificate. What happens on the other hosts, and can I do them in parallel?**

Update one added host at a time. The same procedure applies after every renewal and after a new certificate authority (CA):

1. Copy `data/tls.crt` and `data/tls.key` from the first host.
2. Set owner `65532` and mode `0600` on both files, and delete any transfer copy.
3. Create both containers again.

Step 3 is required, because a running proxy doesn't see a file that `mv` or `install` replaced. Requests fail when a host's copy expires, so pair the runbook with an alert on each host's certificate expiry date.